**The baseline agent in the Claude Cookbook's Programmatic Tool Calling tutorial**

The baseline agent in the Claude Cookbook tutorial on Programmatic Tool Calling (PTC), published November 24, 2025, uses traditional tool calling: claude-sonnet-4-6 requests tools directly, and a Python application runs them and returns the results. Asked which engineers exceeded their Q3 travel budget, the agent worked in stages. Its first Claude API response called `get_team_members` for the engineering department. Its second response requested Q3 expenses for all eight team members at once through `get_expenses`. The run went through the Anthropic Python SDK's beta Messages endpoint with the `advanced-tool-use-2025-11-20` beta.